Priya, an analyst at a market research firm, wants a full export of every Message Batch her team has in its Workspace. Her script fetches one page from the Claude API, then digs through the array to guess where to continue.

The List Message Batches endpoint (`GET /v1/messages/batches`, beta API reference) hands her those positions directly. The response's `last_id` is the last ID in `data`, and passing it as the `after_id` query parameter returns the next page. The response's `first_id` is the first ID in `data`, and passing it as `before_id` returns the previous page.

With `LAST_ID` holding the previous response's `last_id`:

```bash
curl "https://api.anthropic.com/v1/messages/batches?after_id=$LAST_ID" \
    -H 'anthropic-version: 2026-10-21' \
    -H "Authorization: Bearer $ANTHROPIC_API_KEY"
```

Both IDs may be null, so she checks them before reuse.